**My notes say the plugin marketplace setting for Claude Desktop is still beta, so I've kept it out of our managed config. Is that still right?**

Your notes are out of date. Claude Desktop v1.40609.0, released on 2026-08-27, removed the Beta marking from the `allowedPluginMarketplaces` managed configuration key. If the label was your only reason for holding back, it went away with that release.

The change covered that one key and no others. In the same release, the newly added `sshHostAllowlist` key (the SSH host allowlist) shipped marked as Beta, so check the status of each key separately.